**Q: I figured attaching a user profile to a Workspace just sets a fallback that individual requests can skip or override. Is that how it behaves?**

No, it is a strict requirement. When you pass the optional `user_profile_id` to the Claude API's Create Workspace endpoint (`POST /v1/organizations/workspaces`), that user profile is attached to the Workspace, and every inference request through the Workspace must then name it. The API rejects a request that names no profile, and it rejects one that names a different profile.

The attachment is also lasting. The user profile can't be replaced or removed later, and the profile itself can't be deleted until every Workspace that has it is archived.